A climbing gym's membership agent sometimes holds an action for sign-off, and the developer wants a coded rule to decide at night while the front desk decides by day. What must the reply contain?

The reply in Claude Managed Agents (beta header `anthropic-beta: managed-agents-2026-04-01`) is a `user.tool_confirmation` event with two fields besides `type`. `tool_use_id` takes the `id` of the paused tool-use event, the one showing `"evaluated_permission": "ask"`. `result` takes one of two values, `allow` or `deny`.

```json
{
  "type": "user.tool_confirmation",
  "tool_use_id": "sevt_abc123",
  "result": "deny"
}
```

The event goes inside an `events` array POSTed to `/v1/sessions/$SESSION_ID/events`. Either a person or a rule written by the developer should make the choice, so desk staff can answer during opening hours. For the night runs, when no one is watching, the answer is `deny`; replying `allow` to every paused call is never the right shortcut.